**We already have an S3 bucket connected on Bedrock and we're eligible for Enterprise Frontier Safeguards. What should we check before treating Claude Opus 5.6 as zero-retention?**

Put two questions to AWS. First, have AWS confirm that zero data retention is actually on for your account. Being eligible for Enterprise Frontier Safeguards on Amazon Bedrock means your own use of Claude Opus 5.6 can qualify for zero data retention, but you shouldn't rely on it until AWS confirms.

Second, ask whether your connected bucket receives this model's data. Qualifying doesn't require an Amazon S3 bucket, so the question arises only because you have one attached.

The Cyber Verification Program is a separate matter with requirements of its own, so don't assume these terms describe it.